**`ToolResultBlockParamStatus::Running` in the Claude Rust SDK**

`ToolResultBlockParamStatus::Running` is the Rust value for the `"running"` status of async tools on the Claude Messages API, where a slow call gets an immediate answer and its outcome follows in a later `tool_result`. It is chained onto the result that the tool call itself produces:

```rust
call.result("...").status(ToolResultBlockParamStatus::Running)
```

The text passed to `result` can say that the work has begun. Starting the chain from `error_result()` does not work, since that helper sets `is_error` and a block cannot have `is_error` together with `status`.